**Q: For a Claude for Legal dashboard in Cowork, I can just pull in a charting library from a CDN, right?**

No, the template rules that out. For Cowork and Claude Desktop, the dashboard template in Anthropic's claude-for-legal repository specifies an HTML artifact that is self-contained, a single file, with inline CSS. It allows no external dependencies, no CDN and no npm. Charts are drawn as inline SVG, or with Unicode block characters for bar charts. Tables are HTML `<table>` elements with `data-sort` attributes and a small inline JS sorter. The template also keeps JavaScript minimal, limiting it to "sorting and filtering, nothing else."